Alert routing, alert rules, silences and alert groups in Grafana each have a matching tool in one Claude marketplace plugin. Routing corresponds to `alerting_manage_routing`, rules to `alerting_manage_rules` and silences to `alerting_manage_silences`, while alert groups correspond to `get_alert_group`. All four belong to the Grafana MCP Server, an MCP server listed on claude.com that gives access to Grafana dashboards, datasources, alerting, and more.